A penetration tester is asked whether Claude Code can fully stop a malicious installed plugin from running the model's command before approval. She needs the known gaps for her report.

The README of sec-default, Claude Code's security-default mod for organizations, calls this check best effort and lists its limits. They include a command that is encoded, split, written to a file first or handed over in the environment; wrappers off its short list; other quoting or an added argument; other MCP tools that run code; a settings file's path built in pieces; links and other aliases of a path; a plugin's command hooks and MCP servers; and `$.http.fetch`. For a mod (a hook-based plugin) that means harm, the README names `allowManagedModsOnly` as the control.